# Worked example: connecting a Linux lab server to Claude Science

A biologist has RNA-seq counts in `/data/liver-rnaseq` on a Linux lab server and wants Claude Science to plot them there. She uses remote control, which links the server to Claude Science with one command.

1. At claude.ai/science, she selects **Add compute** under **Remote compute** and copies the command.
2. In a terminal on the server, she runs the command and signs in with the same Claude account and organization.
3. She answers yes to the setup questions. On a Mac, she would answer no to the GPU question unless she needed the GPU.
4. Setup asks where to save results. She presses Enter, which selects `~/claude-science-work`. She could instead have entered a new folder outside her data folders.
5. When setup asks to keep it running, she answers yes, so the Linux server stays connected after she closes the terminal. A Mac or WSL works differently: the terminal has to stay open, and the command has to be run again after a restart.
6. Back in the **Add compute** window, she picks the server and selects **Start new chat**.

Her request names the folder that holds the data:

```text
Plot the counts in /data/liver-rnaseq.
```

By default, Claude reads the data folder without changing it and saves results in the folder she chose, `~/claude-science-work`. Reports and exports stay in a separate place, `~/claude-science`. Because the server runs Linux, copies of finished files stay in `~/claude-science` too.